**Letting Claude wait for a subagent in Claude Code**

Claude can start forks by itself in Claude Code because fork mode, the mode that permits this, is enabled unless you disable it. One reason to disable it is so that Claude can wait for a subagent. The off switch is the value `0` in the environment variable `CLAUDE_CODE_FORK_SUBAGENT`, which can go in a settings file:

```json
{
  "env": {
    "CLAUDE_CODE_FORK_SUBAGENT": "0"
  }
}
```